**`sensitivityLabels` in the local Microsoft 365 connector**

`sensitivityLabels` is the configuration setting in which administrators list the Microsoft Purview sensitivity labels to block for the local Microsoft 365 connector, which is built into Claude Desktop on third-party inference. The local connector blocks content according to that list. The list has no effect on the Anthropic-hosted remote connector, which instead follows the labels that a Claude Enterprise organization blocks for the tenant.